**Rebuilding a thinking block from raw events**

*I assemble Claude Messages API responses by hand from server-sent events. I copy the thinking block out of its opening event and append the reasoning text. Is anything missing?*

Yes, the signature, which the API uses to verify the block's integrity. The opening event has empty strings in both fields:

```sse
event: content_block_start
data: {"type": "content_block_start", "index": 0, "content_block": {"type": "thinking", "thinking": "", "signature": ""}}
```

Two delta types fill them in. The `thinking_delta` events provide text for `thinking`, and a `signature_delta` event provides `signature` immediately before `content_block_stop`. Handle both, and treat the block as finished only at the stop event. With the thinking `display` setting at `"omitted"`, a block holding reasoning still sends at least one empty `thinking_delta`, followed by its signature.